**Optional `version` inside a deployment's `agent` setting**

`version` is optional within the `agent` argument of `anthropic_beta_deployment` in the Anthropic Terraform provider, and it controls whether the deployment follows its agent. Set to the agent resource's `version` attribute, it causes an apply that changes the agent to move the deployment onto the new version as well. Left out, the deployment remains on its version when the agent gets a newer one.

```hcl
agent = { agent = { id = anthropic_beta_agent.reporter.id, version = anthropic_beta_agent.reporter.version } }
```